# Worked example: a meeting follow-up plugin with Create with Claude

Priya leads a small project team and wants a Claude plugin, a package of skills, commands, and connectors, to help with follow-up notes. In claude.ai she chooses **Add > Create with Claude** on the your plugins page, and a conversation opens.

**Her description.** She writes as she would to a coworker:

> After each Monday planning meeting I turn my rough notes into a follow-up message. A good one lists the decisions first, then each action item with its owner, and fits on one screen.

The message names the task, says when it comes up, and states what a good result looks like. Those are the three things a Create with Claude description should cover.

**Claude's questions.** Claude asks follow-ups, including which of Priya's connectors the plugin should use. She picks one, knowing that any of these choices can be changed later. When the file card appears in the conversation, she selects **Save plugin**.

**Her review.** Priya doesn't rely on the plugin yet. She opens it from the your plugins page and reads through the skills, commands, and connectors inside. Because it bundles a connector, she signs in to that connector from the plugin's page.

**Her test.** She starts a chat, pastes last Monday's notes, and asks for a follow-up message. This is the kind of request the plugin was made for, so she can check whether Claude follows the plugin's skills, with decisions first and owners beside each action. In the Claude desktop app, she could run the same test as a Cowork task.